**Premise probe: when and what to check**

The premise probe is a gate in the `/claude-api hillclimb` loop for rounds whose change to the Claude-powered app is validated server-side at create or call time, such as a model parameter, a tool config or `effort`, as opposed to prompt content. One case is run first. Confirm that the setting is accepted and, where the response exposes it, echoed back. A loud validation error at this point is the cheap result; the costly one is a runner that degrades the error into retries or scored zeros and completes the full set anyway.